An investment analyst has a memo outline in Word with an empty thesis section and a blank summary table, and has been retyping figures from a company's annual filing, the 10-K. Finance memo drafting is one of the uses of Claude for Word, the add-in that brings Claude into Microsoft Word on Pro, Max, Team, and Enterprise plans. It can be asked to build out investment memos and finance writeups.

After uploading the filing, the analyst writes: "Draft the Investment Thesis section with three points, pulling the numbers from the uploaded 10-K." For the table: "Populate the summary table with revenue, gross margin, and FCF for the last three years." FCF is free cash flow.

The analyst still checks the figures. Claude for Word is not recommended for replacing financial judgment, or for audit-critical documents without verification.